A Mobile app restriction, set on Claude Team or Enterprise plans, affects data saved on a phone differently by app version. Newer Claude Mobile app versions may hide the organization and later remove its saved copy from the phone, including unsent drafts. Nothing is deleted from the user's account. Older app versions are blocked too, but they may show a generic error and don't remove saved data. A phone that's offline keeps its copy.